**A February report that drops its last day**

Olu, an operations engineer at a retailer, requested Claude activity for February 2026 and set the range to end on the 28th. That day's activity was missing from the totals.

On the Claude API's List User Activity endpoint (Claude Enterprise plan, `read:analytics` scope), `ending_date` is exclusive, so covering all of February means naming March 1:

```
GET /v1/organizations/analytics/users?starting_date=2026-02-01&ending_date=2026-03-01
```

The parameter is a UTC date in YYYY-MM-DD format and is valid only alongside `starting_date`, the inclusive start of the range. It can be at most today and at most 366 days after `starting_date`. If Olu omits it, the end defaults to today. That default is resolved once, when the first page is served, and reused for the rest of the pagination sequence.